**Won't the API server just reject my `storedVersions` patch if some objects are still `v1alpha1`? I'm moving self-hosted Claude Managed Agents sandboxes on GKE and was counting on that as a safety net.**

That safety net doesn't exist. `storedVersions` is the status field where each Agent Sandbox custom resource definition (CRD) records the API versions that its objects are stored in. Kubernetes lets you set it to `["v1beta1"]` without checking that the objects were rewritten.

You have to enforce the order yourself. First re-store every sandbox, sandbox claim, sandbox template and sandbox warm pool in the cluster as `v1beta1`, and patch the CRDs only after that. An object that you missed can't be read or deleted once `v1alpha1` is gone.